**Q: I searched the Compliance API settings response for "security_center" and found nothing. Is Security Center reported at all?**

It is, under names that begin with `security_posture`. The Claude Compliance API's `GET /v1/compliance/organizations/{organization_id}/settings` defines two such settings. The boolean `security_posture_page_enabled` reports whether the Security Center page in organization settings is on. The integer `security_posture_comparison_window_days` gives how many days of changes Security Center is set to show, either 7 or 30.

```json
{"type": "integer", "name": "security_posture_comparison_window_days", "value": 30}
```

If an entry is missing altogether, remember that this endpoint generally omits settings that the organization's administrators cannot change, such as ones not available to the organization.